The head of engineering at a logistics startup is asked by his board what connecting Claude to the company's monitoring setup would actually let the team do. He wants an answer in one sentence before the meeting.

His company uses Monte Carlo, and the Monte Carlo listing in the Claude marketplace supplies that sentence. According to the listing, the Monte Carlo MCP server gives Claude direct access to the user's data & AI observability platform. It names four kinds of work: "Query alerts, explore lineage, create monitors, and evaluate AI agent performance across your entire data stack." He can report those four capabilities as the listing's own description. To try them, his team adds the plugin through the "Add to Claude" link at claude.com/marketplace/plugins/monte-carlo.